Noor runs the archive of a regional theatre and is writing a small server so that an AI application can see which scanned playbills exist. She wants to know the least she must say about each item, since many scans have no known file type or size yet.

The Model Context Protocol (MCP) covers this with the `Resource` type. In the 2026-07-28 schema, a `Resource` describes a known resource that the server is capable of reading. Two string fields are required: `name`, and `uri`, which holds the resource's URI. The other seven, `icons`, `title`, `description`, `mimeType`, `annotations`, `size` and `_meta`, are optional.

```json
{
  "uri": "file:///archive/playbill-1987.txt",
  "name": "playbill-1987.txt"
}
```

That object is enough for each playbill. Noor can add a `title` or `mimeType` later, item by item, as the catalogue improves.